**Q: When a practice question could come out two ways depending on whose law applies, how is Claude supposed to decide the "right" answer in the law student plugin?**

The `bar-prep-questions` skill in the Law Student plugin of Anthropic's claude-for-legal repository tells Claude to classify every question by the body of rules that applies and to state which one governs.

General, federal or majority-rule questions take the Uniform Bar Exam (UBE)/majority rule as correct. That group covers MBE-style questions, federal courts, the FRE, the FRCP, constitutional law and the common-law core.

Jurisdiction-specific questions take the rule of the student's own jurisdiction as correct. The examples given are California professional responsibility, California Evidence, community property, the Louisiana civil code and NY Law Exam topics.